Four numbers from the last projected year are listed separately for the valuation in Task 3 of the initiating-coverage skill. In the template that year is 2029E, the final estimate column, and the numbers are revenue, EBITDA, EBIT and unlevered free cash flow. EBIT is earnings before interest and taxes; EBITDA also excludes depreciation and amortization. Claude lists them under the heading Terminal Year Metrics on the DCF Inputs tab. Anthropic publishes the skill in the equity-research plugin of its anthropics/financial-services repository.